Each research note in the research-agent demo gets its own treatment when the notes are summarized: Claude states which topic or subtopic the note covers, what its main findings are and which key sources it used. This per-note account forms the Detailed Findings by Topic section, required by the `/summarize` slash command in Anthropic's repository anthropics/claude-agent-sdk-demos.